A contracts officer who recently moved between departments is filling in an internal request form that asks for his organization, his role, and the kind of seat he holds in Claude for Government. He doesn't remember any of it and considered digging through old onboarding emails. The **Account** tab of the Claude for Government Account portal answers all three questions. It shows who the user is and what access they have, including name, email address, organization, role, and seat tier. He opens his agency's Claude for Government address followed by `/gateway` in a browser, signs in, and selects **Account**. If something about his access needs explaining, his organization's owner is the person to ask.